Function signatures set up in the file and an explanation of the trade-offs accompany a request for the user's own code in one Claude Code learning mode. Claude supplies both when it asks for the contribution. The mode comes from the Learning Output Style plugin, which is listed in the plugin marketplace on claude.com.